**We tried customer-managed keys and would like to go back to running Claude without one. Where's the off switch?**

There isn't one. A workspace or organization that uses a customer-managed encryption key (CMEK) can't go back to having no key, and it can't switch to a different key either.

Your options depend on the product. On Claude Platform, create a new workspace with no key (or with a different key, if that's what you want) and move your traffic to it. On Claude Enterprise, there's no way to change keys or stop using CMEK within the organization.

After moving traffic on Claude Platform, think before deleting the old key in your key management service: Anthropic can't recover data protected by a deleted key.